`runner.compact_before_next_turn()` doesn't guarantee a compaction in the Anthropic Python SDK tool runner (`compact-2026-09-04` beta). The pending compaction is skipped with a warning if the run ends on a turn cut short with tool calls whose results were never sent, for example `stop_reason == "max_tokens"`. With the resumption beta, the same applies to a turn whose last complete block is thinking or a server tool's call or result. Stopping at `max_iterations` or using `break` to leave the loop also skips it. Should the API return no summary, the runner logs a warning and leaves the history unchanged.